Priya's internal dashboard shows that a short research run cost hundreds of dollars, and the column sorts in a strange order. She had displayed the cost field from Managed Agents (beta) exactly as it arrived.

The `amount` inside `usage.list_cost` is neither a number nor dollars. It is an integer string counted in cents. That holds for the `list_cost` on a session and on each thread, both of which give the token cost at public list rates. Converting takes one line of Python:

```python
def dollars(list_cost):
    return float(list_cost.amount) / 100

usage = client.beta.sessions.retrieve(session_id, betas=BETAS).usage
print(f"${dollars(usage.list_cost):.2f}")
```

An `amount` of `"347"` therefore displays as $3.47. When Priya adds up several worker threads, she converts each one first, as in `sum(dollars(t.usage.list_cost) for t in workers)`. `BETAS` is the betas value passed on each call.